**Firecrawl in the Claude marketplace**

Firecrawl is a plugin listed in the Claude marketplace under the short description "Search and extract web data." Its listing carries an "Add to Claude" button, which is how it is offered to Claude users.

The listing describes the plugin's work in two groups. The first covers finding and retrieving information. By the listing's account, Firecrawl helps users search the web, extract the content of pages and documents, discover providers of structured data, and research two particular kinds of material: developer documentation and scientific papers.

The second group is introduced as additional support and has five items. These are browser interactions, crawls that span multiple pages, structured research jobs, monitoring of websites for changes, and checks on an account's credit usage.

Scientific papers are the subject that shows most plainly in the plugin's tool names. A tool here is one of the individually named functions that the plugin lists. Four of them share the prefix `firecrawl_research_` and refer to papers:

- `firecrawl_research_search_papers`
- `firecrawl_research_inspect_paper`
- `firecrawl_research_read_paper`
- `firecrawl_research_related_papers`

Two of these names end in the singular "paper" (inspect and read), and two end in the plural "papers" (search and related). The listing gives these names without individual descriptions, so the statement that Firecrawl helps research scientific papers comes from the plugin's overall description rather than from text attached to any one tool.